The weather report in Anthropic's oncall-kit is an opt-in routine that updates a status canvas. In the fictional example ONCALL.md the canvas is "Checkout weather," and the cadence targets are 10 min with a page-severity incident open, 20 min with any incident open, and 60 min when quiet. The report uses four mood tiers: sunny, partly_cloudy, overcast and stormy. Their boundaries are set in the policy file, and the weather skill reads them and never invents them.